**No single party sees everything a Skill is missing**

Guessing at what an agent lacks is a weak basis for editing its instructions, so changes to an Agent Skill should follow from watching the Skill in use. The gaps surface when an agent performs genuine tasks with the Skill, and that agent is labeled Claude B. Working out what agents need and rewording `SKILL.md` falls to a second, expert instance labeled Claude A. The human developer adds knowledge of the domain. Together these three make up the workflow Anthropic recommends for Skill development.